**Can you lay out the whole tracked-changes review process from start to finish?**

In the docx skill from Anthropic's November 2025 article "How to create Skills: Key steps, limitations, and examples", the redlining workflow for reviewing a Word document with tracked changes has six steps:

1. Get a markdown representation of the document, with tracked changes preserved.
2. Identify all the changes needed and group them into batches.
3. Read the documentation file `ooxml.md` and unpack the document.
4. Implement the changes in batches.
5. Pack the unpacked directory back into a .docx after all batches are complete.
6. Do a final verification of the complete document.

Planning therefore happens in steps 1 and 2, before the file is unpacked in step 3.